A Claude connector gives Claude access to an outside service on the user's behalf once the user connects it. In its April 23, 2026 announcement, Anthropic made three statements about that access. Data from the connected app isn't used to train Anthropic's models, the app doesn't see the user's other conversations with Claude, and the user can disconnect it at any time.